**Q: Our release process cuts a new agent version whenever anyone wants a different toolset, even for a single debugging session. Is that really required in Claude Managed Agents?**

It isn't. In Claude Managed Agents (beta), an existing session accepts updates to `agent.tools` and `agent.mcp_servers`, so one session can get a different set of tools or MCP servers with no new agent version. The change is session-local: the underlying agent keeps its saved configuration.

Two conditions must hold when you send the update. The session's status has to be `idle`, and no workflow run can be open. An open run, running or paused, makes the update fail with a 400 error even on an `idle` session.